**How long a task-level approval lasts for built-in tools**

Up to four hours after it was granted, an approval for a bundled write tool can survive quitting and reopening Claude Desktop on 3P (third-party deployments). That carry-over needs version 20.24353.0 or later and is turned off when `mcpPersistentAlwaysAllowEnabled` is `false`. Otherwise quitting the app ends the approval, as does archiving or deleting the task. Users grant it from the prompt in a task or chat, for a built-in write tool with no `toolPolicy`, in version 19.28495.1 or later, by choosing **Allow for this task**.